**`--transform id` inside command substitution**

`--transform id` tells the `ant` CLI to print only the `id` field of a Claude API response, since `--transform` takes a GJSON path that filters the output. Adding `--raw-output` removes the JSON quotes from that string, leaving a value that a shell variable can hold directly:

```bash
AGENT_ID=$(ant beta:agents create \
  --name "My Agent" \
  --model '{id: claude-opus-5-6}' \
  --transform id --raw-output)
```

The example creates an agent, a beta resource, and stores its ID in `AGENT_ID`.